**The `code-review` plugin workflow and when it fits**

A Claude Code GitHub Action workflow that installs the `code-review` plugin and runs its skill uses the same plugin as the review workflow from quick setup, the path that starts with `/install-github-app` in Claude Code. Writing the workflow yourself suits you when you want control over the prompt, the model and the triggers. A separate product, Code Review, gives automatic pull request reviews with no workflow file to maintain.